To get a talking avatar to speak a script without running text-to-speech and then overlaying lipsync, the line can simply be quoted in the video prompt. Seedance 2.0 R2V (reference-to-video) then generates matching dialogue audio natively and syncs the lips within the same segment. This native audio per segment is one of the advantages over legacy TTS + lipsync chains that the UGC video pipeline of the QuickDesign skill, in anthropics/claude-plugins-community, claims for its method.